Selecting a workspace, picking a key and saving are the final actions when you put a Claude Platform workspace on Anthropic-managed storage under your own key. Customer-owned storage adds an earlier task, because the organization first needs a storage destination connected under **Storage destinations**. In both cases the permanent attachment of the customer-managed key (CMEK) happens on the Claude Console's Data retention page (https://platform.claude.com/data-controls/retention), where the workspace selector sits at the top and the setting is labeled **Encryption key**.